Downloading every Claude event and discarding most of them in a loop is how a restaurant franchise's reporting script finds what happened in two of its regional organizations. The developer wants the server to do the sifting.

The Compliance API Activity Feed accepts repeatable filters in array-bracket syntax: `organization_ids[]`, `actor_ids[]`, and `activity_types[]`, each passed once for every value.

```bash
curl --fail-with-body -sS -G \
  "https://api.anthropic.com/v1/compliance/activities" \
  --data-urlencode "organization_ids[]=$ORG_NORTH" \
  --data-urlencode "organization_ids[]=$ORG_SOUTH" \
  -H "x-api-key: $ANTHROPIC_COMPLIANCE_ACCESS_KEY" \
  -H "anthropic-version: 2026-10-21"
```

One gap matters before the old loop is deleted. A request filtered by `organization_ids[]` omits activities that belong to an account. If the report also lists a region's sign-ins and sign-outs, the script reads them with a key restricted to that organization.